Every vendor in Rafael's market, his own startup included, calls itself "easy to use". He wants a claim that buyers care about and that sets his product apart.

When analyzing positioning, the competitive-brief skill in Anthropic's product-management plugin looks for four kinds of gaps and opportunities:

- **Unclaimed positions**: value propositions that matter to buyers and that no competitor owns.
- **Crowded positions**: claims every competitor makes, which have lost meaning.
- **Emerging positions**: new value propositions driven by market changes such as AI, remote work or compliance.
- **Vulnerable positions**: claims competitors make but cannot fully deliver on.

A value proposition is the outcome a product promises. By these definitions, Rafael's "easy to use" is a crowded position. He goes through rivals' claims and buyers' needs, sorting them into the four groups, and looks for promises nobody owns and promises that rivals fail to keep.